A handler, in the beta tool runner of the Claude API's Go SDK, is the function passed to `toolrunner.NewBetaToolFromJSONSchema` that carries out a tool call. It can also serve as the gate for approvals. A manual loop is the usual choice when a person must approve a call first, but code that already uses the tool runner can put the approval check inside this function.